**Q: I'm fairly new to Claude Code. I believe I just type /fast while I'm on Fable 5.2 to make it respond quicker. Have I got that right, or is there more to it?**

You have the command right. While you're using Claude Fable 5.2 in Claude Code, run:

```
/fast
```

This uses Fast mode, an option that speeds up Claude Fable 5.2 output by as much as 2.5 times. There is a version requirement: you need Claude Code 2.1.321 or later, so check your version and update if it is older. If you are on a subscription plan, Fast mode runs on usage credits, and a Team or Enterprise Owner has to turn it on first.